**Q: I'm new to Claude Code and would like my own color scheme. How do I make one, and could I share it with my team?**

A: Custom themes have been supported since Claude Code 2.1.118, and there are two ways to work with them. From the `/theme` command you can create named custom themes and switch between them. If you prefer editing files, you can hand-edit the JSON files in `~/.claude/themes/`. For sharing, plugins can ship themes through a `themes/` directory, so a plugin is one way to distribute a theme to other people.